`--no-browser` modifies `ant beta:sessions connect <session-id> --web` so that Anthropic's `ant` CLI skips opening a browser. Without it, `--web` starts a local server on `127.0.0.1`, serves the Console's session viewer for the Claude Managed Agents session, prints the URL and opens it. That server stays up until Ctrl+C. The page communicates only with the local `ant` process, and `ant` makes the API calls, which keeps credentials inside the CLI.